**Autopsy of a rejected token-count request**

A research assistant counts tokens before each call to Claude. After its header changed to `anthropic-version: 2026-10-21`, the first 400 error came from token counting, before any Messages call was made. That is expected: the Messages API breaking changes of Claude API version `2026-10-21` cover `POST /v1/messages`, token counting, and each request in a Message Batch created with that version.

The conversation held five notable items:

1. **User turn: a document with `"citations": {"enabled": true}`.** Valid. The setting is still accepted on documents and on search results.
2. **Assistant turn: Claude's earlier reply, with `citations` on its `text` blocks.** Valid, and it can be sent back as it is.
3. **A web fetch tool result that Claude returned, containing a document.** Valid, since the document is nested in another block.
4. **Assistant turn: a `document` block the app inserted as a top-level item.** Rejected with a 400. The fix was to send it in a `user` message.
5. **User turn: a `search_result` block whose inner `text` block had a non-empty `citations` array.** Rejected with a 400. A `text` block in a `user` message can't carry citations, nested in a search result or not, so the app now removes the array.

Once counting succeeded, the Messages call itself failed for a third reason: the app set `top_k`. Version `2026-10-21` answers `temperature`, `top_p` or `top_k` with a 400 in Messages and Message Batch requests, default values included, and the latest major SDK and CLI versions no longer offer them. The app deleted the parameter.